To place the complete Zoom meeting experience inside an integration, whether that integration runs on the web, on mobile, on desktop, or headless, the tool is the Zoom Meeting SDK. That characterization comes from `build-zoom-meeting-sdk-app`, the reference skill that the partner-built Zoom plugin for Claude, published in Anthropic's knowledge-work-plugins repository on GitHub, devotes to this SDK.